A scan may be unreadable or cut off, a holding may lack its cost basis, a statement may carry a stale date, and one account may seem to show up in more than one file. When Claude meets any of these four problems while merging a prospective client's files into a single consolidated view, it is instructed to flag the problem instead of quietly working around it. The instruction is part of prospect-intake, a skill in the Claude for Financial Advisors plugin from Anthropic.